**Blaze SQL works in Claude dashboards, right?**

Yes. The summary line of the Blaze SQL plugin's listing in the Claude marketplace ends with the sentence "Works in Claude dashboards." That same line says the plugin queries databases such as SQL Server, PostgreSQL, MySQL and Redshift "with shared context, governance, observability." So the listing attaches three qualities to the plugin's database queries, namely shared context, governance and observability, and it states dashboard support alongside them. These are the listing's own claims about Blaze SQL, which it also spells BlazeSQL.